**Design note: records around Skill deletion on Google Cloud and AWS**

*Context.* A team manages custom Agent Skills with the Skills API on two platforms, Claude Platform on AWS and Claude Models on Google Cloud (Anthropic managed). It is about to stop sending the `skills-2025-10-02` beta header. After that, one delete call takes a Skill and all of its versions, so the team wants to be able to trace deletions.

*Logging decisions.* On the AWS side, the team turns on AWS CloudTrail data events, which is how Skills API requests are audited there. On the Google Cloud side, it turns on Data Access logs in Cloud Audit Logs. That second source has a gap, since Claude Console actions can be missing from it. The Compliance API fills the gap through its Activity Feed, which records Skills and Skill versions being created and deleted from the Claude Console, a CLI sign-in, or a Developer API key.

*Ordering.* The Compliance API is switched on before the cleanup begins. It records only while it is on, and operations from a period when it was off are unrecoverable.

*Leftover empty Skills.* The beta allowed deleting a Skill's only version. A Skill emptied that way will not appear in list responses, and fetching it with `GET /v1/skills/{skill_id}` gives a 400 error. The team can restore it by uploading a version or can delete it.

*Retention.* Skill definitions and execution data follow Anthropic's standard data retention policy. Agent Skills fall outside zero data retention (ZDR) arrangements.